The Compliance API can be turned off on Claude Platform without losing Access Transparency events, the `anthropic_access` records of Anthropic personnel viewing your data. Anthropic goes on recording them, and you can read them once the API is on again. Be careful about everything else in the Activity Feed: your organization's other activity isn't recorded during the off period, and it can't be recovered later.